**Q: Any concrete example of Claude catching something in Semgrep's testing that other models missed?**

Bence Nagy, Staff Engineer at Semgrep, gave one involving Claude 3.7 Sonnet and an auto-generated file, which is a file produced as output from some other generating source. In Anthropic's case study he said: "It was the only model that recognized a vulnerability in an auto-generated file, advising developers to fix the generating source rather than editing the output file directly." The advice pointed developers to where the file came from instead of to the file itself. Nagy offered this case in support of his view that Claude 3.7 Sonnet "demonstrated remarkable code analysis capabilities with deeper contextual understanding."